An events team works across time zones. When Amara's shift ends halfway through drafting a conference schedule with Claude, she copies everything into a handoff note so that Jonas can start over with it in the morning.

Claude Tag in a Slack channel suits this handoff. In a channel running the New version (Claude Tag, which replaced the earlier per-user Claude in Slack), anyone can reply in a thread to steer the work, and the result remains where the team can see it and pick it up. Amara mentions `@Claude` in the events channel with her request. Jonas later replies in that same thread with his corrections, and he is working with the same session, because Claude Tag keeps one persistent session per thread. They should use a channel for this, since a one-to-one direct message runs on the individual's own claude.ai account.